Hana leads operations at a design agency on a Claude Enterprise plan and tracks how many Cowork sessions rely on each connector. Part of her team now works with Cowork's features inside claude.ai chat, a mode named Chat and Cowork unified, and she needs the session count for that mode.

The field to read is `chat_cowork_unified_metrics.sessions.distinct_session_connector_used_count`, returned by Get Connector Usage (`GET /v1/organizations/analytics/connectors`) to an API key with the `read:analytics` scope. It measures what `cowork_metrics.distinct_session_connector_used_count` measures, distinct Cowork sessions that used the connector, but for activity recorded while members had the unified mode on.

Two caveats belong in her report. A date-range query (`starting_date`/`ending_date`) gives an approximate value, with typical error below 2%. An aggregated row returns null when a distinct count cannot be computed. Where the unified mode is not available, `chat_cowork_unified_metrics` is left out of the response entirely.